Claude can understand Excel spreadsheets and PowerPoint presentations, according to Anthropic's Claude product overview page. For Excel, the page names three extensions: .xlsx, .xls and .xlsm. For PowerPoint, it names two: .pptx and .ppt. Spreadsheets and presentations are separate categories in the page's list of the files that Claude can read, create, edit and analyze.